Last week a wedding photographer gave Claude in Chrome standing permission on her gallery website. Today Claude organized albums there without interruption, then stopped and asked before saving a file to her computer. She thinks the permission may have lapsed.

What she met is a protected action. Even after you choose "Always allow actions on this site," Claude in Chrome still asks for explicit approval before three things:

- Downloading a file
- Entering potentially sensitive information into a page
- Granting authorizations

She approves the download if she wants it. For other actions the ongoing permission still applies, which is why that option is only for sites she completely trusts: Claude may take unintended actions across the website. She can check the site's status under **Your approved sites** in the extension settings. Claude in Chrome requires a Pro, Max, Ultra, Team or Enterprise plan.